Two sister teams want the same beta on Claude Platform on AWS. One builds a quoting tool for a roofing supplier and has never discussed the program with Anthropic. The other, running a warehouse-labeling assistant in a separate organization, heard from its Anthropic account team last month that access was granted. Both wonder what to do first.

The program is Enterprise Frontier Safeguards (EFS), and only eligible organizations can get it. The quoting team, which Anthropic hasn't approved, must apply for EFS first and accept the terms afterward. In the Verification Portal, its **Enterprise Frontier Safeguards** card showing **Apply** points to that step.

The labeling team can skip accepting the terms, since its account team already gave the organization access. It moves on to adding cloud resources, turning on EFS for a workspace and checking the setup.